Suppose a Python service shares one Claude API client across its code, and a single request to `claude-opus-5-6` should use a shorter timeout and more retries while every other request keeps the client's own settings. The Anthropic Python SDK can override settings for just that call and leave the shared client unchanged. The override is inserted before `.messages.create` with the method `with_options()`:

```python
client.with_options(timeout=5.0, max_retries=5).messages.create(
    model="claude-opus-5-6",
    max_tokens=1024,
    messages=[{"role": "user", "content": "What is the capital of France?"}],
)
```